**Q: I chose a session from another project in Claude Code's picker and it didn't open. It just put something on my clipboard. Is that a bug? Sessions from my other worktrees open fine.**

That's the intended behavior. What happens depends on where the selected session comes from.

A session from another worktree of the same repository resumes in place. If that session's own worktree no longer exists, Claude Code resumes it in your current directory.

A session from an unrelated project isn't opened directly. Claude Code copies a `cd` and resume command to your clipboard instead. The exception is when that project's directory no longer exists: Claude Code then resumes the session in your current directory, because the `cd` command would fail.